**Q: Our team runs Claude through Google Cloud, the Anthropic managed option. How do I unpause a Managed Agents deployment there, and where does the workspace ID go?**

The workspace ID goes into the URL path, along with your Google Cloud project. Here is the beta Unpause Deployment call on Google Cloud (Anthropic managed):

```bash
curl https://claude.googleapis.com/v1/projects/$ANTHROPIC_GOOGLE_CLOUD_PROJECT/locations/global/workspaces/$ANTHROPIC_GOOGLE_CLOUD_WORKSPACE_ID/invoke/v1/deployments/$DEPLOYMENT_ID/unpause \
    -X POST \
    -H 'Content-Length: 0' \
    -H 'anthropic-version: 2026-10-21' \
    -H 'anthropic-beta: managed-agents-2026-04-01' \
    -H "Authorization: Bearer $(gcloud auth application-default print-access-token)"
```

After `/invoke` comes the usual `/v1/deployments/{deployment_id}/unpause` path, and the location segment is `global`. The bearer token in this example is an access token printed by `gcloud auth application-default print-access-token`. The POST has no body, hence `Content-Length: 0`.